**Q: Turns out our model and platform combination can't take system-role messages mid-chat. What's plan B for passing Claude a new instruction from our app?**

Wrap the operator instruction in a `<system-reminder>` block inside a user turn of your Claude API request:

```json
{"role": "user", "content": [
  {"type": "text", "text": "<system-reminder>Answer in French from now on.</system-reminder>"},
  {"type": "text", "text": "<user's message>"}
]}
```

For prompt caching, this behaves like a mid-conversation `role: "system"` message: it comes after the history, so the cached prefix survives. The weakness is authenticity. Anything that writes to user-visible input can forge text in user content, including such a block, whereas `role: "system"` is the non-spoofable operator channel. Prefer that channel wherever both model and platform support it.